Which chat gets permanently deleted by the Claude API's Delete chat compliance endpoint is set in the URL. The chat's tagged ID, a string that looks like `claude_chat_abc123`, fills the last segment of the path in `DELETE /v1/compliance/apps/chats/{claude_chat_id}`. That segment is the path parameter named `claude_chat_id`, and the endpoint has no other path parameter.